**Q: I got the text from Claude, went off to make lunch, came back and typed in the code, and it doesn't work. I thought these codes stayed good until you used them?**

They don't. The verification codes that Claude texts during account signup are temporary, so a code left sitting may stop working. If you have received more than one, make sure you are entering the most recent. To get a fresh code, click "Try again," which restarts phone verification and sends a new one to your number. Request it when you have your phone in hand, and type it in as soon as it arrives.